**The lookback window in Claude prompt caching**

The lookback window limits how far back an earlier cache entry can sit and still be found in Claude prompt caching. It matters in growing conversations. If the cache breakpoint (the block marked with `cache_control`) moves 20 or more blocks past the last cache write, the prior entry lies outside the window. A single breakpoint is sufficient for most prompts, but this case is one of those that require multiple breakpoints.